Diligence on an M&A deal produces findings that different readers need at different levels of detail. Leadership wants an executive summary, and the people working the deal want a fuller working summary. In Anthropic's anthropics/claude-for-legal repository on GitHub, the job of rolling those findings into one briefing "at the right altitude for the audience" goes to a skill named deal-team-summary, which ships inside the Corporate Counsel Plugin (corporate-legal).